Lena manages volunteer intake for a food bank and uses a short phone screen to sort applicants. Claude Opus 5.5 turned her spreadsheet export into a signal audit workbook, which shows which screening criteria predict success. Before changing the phone screen, she recounted one success rate from the raw rows and got a different number than the workbook shows. Her first impulse is to overwrite the cell with her own figure and carry on.

The better move is to return to the conversation and tell Claude exactly which number is off. She might write: "The success rate for the phone screen in the signal audit tab doesn't match my hand count from the export." Claude then rebuilds the calculation and shows its work, so Lena can follow each step and compare it with her own tally before touching her screening process.